**Finding the cloud provider of an External Storage bucket**

Whether an organization registered an Amazon S3 bucket or a Google Cloud Storage bucket as its External Storage is visible in the Claude Compliance API activity feed. S3 buckets are described by an `Aws` object and Google Cloud Storage buckets by a `Gcp` object, each holding the settings at that provider. The object is the value of `provider_config`. It belongs to the entry written when an organization registers a bucket it owns, which `GET /v1/compliance/activities` lists under the type `org_external_storage_created`.